# Checklist: investigating a Zoom SDK crash on iOS or Android

This checklist follows the mobile guidance in the Zoom plugin's "SDK Logs & Troubleshooting" reference, part of Anthropic's knowledge-work-plugins repository.

## iOS

- [ ] Logging is enabled in the init parameters, with a prefix for the log files.

```swift
let initParams = MobileRTCSDKInitParams()
initParams.enableLog = true
initParams.logFilePrefix = "zoom_sdk"
```

- [ ] Crash reporting is on, and the log path is printed so that the files can be collected.

```swift
// Enable crash reporting
MobileRTC.shared().setEnableCrashReport(true)

// Get logs
let logPath = MobileRTC.shared().getLogPath()
print("Logs at: \(logPath)")
```

- [ ] `MobileRTCMeetError_Success` is being treated as success. That is its listed meaning on iOS, even though the name contains the word "Error".

## Android

- [ ] Logging is enabled on `ZoomSDKInitParams`. The `logSize` value is expressed in MB, and the example uses 5.

```kotlin
val initParams = ZoomSDKInitParams().apply {
    enableLog = true
    logSize = 5 // MB
}
```

- [ ] Logcat has been checked for crashes with `adb logcat -s ZoomSDK:V`.
- [ ] ProGuard has been ruled out. The reference names an enabled ProGuard as a possible cause of an SDK crash and says to disable ProGuard/R8 for Zoom SDK classes. It adds two keep rules to `proguard-rules.pro`, one for classes and one for interfaces:

```
-keep class us.zoom.** { *; }
-keep interface us.zoom.** { *; }
```

- [ ] `MEETING_STATUS_INMEETING` is being read as a status. On Android it means "in meeting".